Changing how long a SPIFFE workload's Claude API access token lasts is separate from changing how long its identity token lasts. The workload presents a JWT-SVID, and the exchange hands back an Anthropic access token that the SDK refreshes on its own before it expires. Only the second of these is governed by the federation rule. The field responsible, given an example value of 600, is `token_lifetime_seconds`:

```json
"token_lifetime_seconds": 600
```